# How Claude Security scans a project over time

Claude Security, in beta for Enterprise plans, watches codebases for security vulnerabilities. Its work on a project starts with one deep scan, called the baseline, and continues with follow-up scans as the code changes.

The baseline can finish in several minutes or run for hours, depending on how large the repositories are. Nobody has to keep the page open while it runs. A user who has enabled email notifications for Claude Security gets an email once the project's scan completes, provided that it produced new findings.

No timetable governs the scans that come after the baseline. Claude looks for new commits and scans the changes regularly, guided by how risky and complex they are. The length of such a scan also varies, with the repository and with the actions that the agent takes.

Each follow-up scan is either full or incremental. Claude reviews what changed and picks the scope from risk, complexity and the scan effort, and it also weighs the settings, the scope and the time that has passed. The Activity tab records which kind ran and which specific changes were scoped.

Scans are stochastic by design, so scanning identical code twice can give different results. A traditional static analyzer applies fixed pattern matches. Claude Security instead runs an agent that reasons over code context and adapts its analysis on every run, and that depth is what catches logic-level vulnerabilities.

A Claude Mythos model powers the scans. Users receive its findings but have no direct access to the model. Some subcomponents may run on other models where Mythos-class reasoning is unnecessary, such as enumerating a project directory. The chat inside each project is separate: the team chooses its model from those that the organization allows.